Omar agreed to shepherd a Model Context Protocol (MCP) proposal to completion, and now a pull request full of TypeScript tests has appeared. He wonders whether he has to audit each line himself. The author has also asked him whether one ambiguous sentence counts as a binding rule.

SEP-2484 (created 2026-03-27, status Final) divides the work. As the SEP's sponsor, Omar verifies that the traceability file is complete. That file, `sep-NNNN.yaml`, maps each normative requirement to a conformance check or a documented exclusion. He also decides what counts as a normative requirement, so the ambiguous sentence is his call. He does not review the test code, which goes through the conformance repository's normal PR review. His job is to compare the SEP's Specification section with the file's rows and confirm that nothing is missing.